A tool's `name` and its per-property `description` strings each have a recommended style in the Claude API. The name should be clear and descriptive, as in `send_email`, `search_database` or `get_weather`. Inside `input_schema`, the JSON Schema for the tool's inputs, every property should carry a description of its own, separate from the description of the tool as a whole.

```json
"location": {
  "type": "string",
  "description": "City and state, e.g., San Francisco, CA"
}
```